`stop_reason` decides when an agent is done in the Claude Cookbook multi-agent latency notebook's Python `run_agent` loop. An agent finishes when the Messages API response has a `stop_reason` other than `tool_use`, or contains no `tool_use` blocks. When the reason is `max_tokens`, the final text gets the prefix `[name hit max_tokens; answer truncated]`, with the agent's own name, since a cut-off answer would otherwise look like a fast run.

```python
calls = [b for b in resp.content if b.type == "tool_use"]
if resp.stop_reason != "tool_use" or not calls:
    ...
    if resp.stop_reason == "max_tokens":
        final = f"[{name} hit max_tokens; answer truncated] {final}"
```